An analyst named Chloe asked Claude to audit her team's reporting scripts and produce a summary file. Scrolling the main conversation, she can't find the complete findings or the file, and she is about to ask Claude to paste it all again.

The results are one click away. Chloe is working in a Claude Code project (Projects are in public beta on Pro, Max, Ultra, Team, and Enterprise plans), where Claude hands work to threads that run in parallel. Each new thread shows up in the project conversation, and clicking it opens the thread. A thread's full results stay inside that thread, so she opens it to read them. For the summary file she has a second route: files a thread produced also appear in the project's **Context** tab, which sits beside **Threads** in the Overview pane next to the conversation.